A chain of two Anthropic SDK middleware, called A and B here, handles one attempt in six steps:

1. The SDK passes the request to A.
2. A forwards it to B.
3. B forwards it to the HTTP client.
4. The HTTP client returns the response to B.
5. B returns it to A.
6. A returns it to the SDK.

These steps repeat for each attempt, including each automatic retry. Only after the last attempt does the SDK return the result to the code that made the API call.